**Q: What arguments go into the server constructor and into each tool registration in the Cloudflare Workers MCP example?**

In the example from the `build-mcp-server` skill (Anthropic's mcp-server-dev plugin), `new McpServer()` takes two objects: the first holds `name` and `version`, and the second holds an `instructions` string. `registerTool()` takes three arguments: the tool name, a config object, and an async handler. The config has a `description`, an `inputSchema` written with zod, and `annotations` such as `{ readOnlyHint: true }`. The handler returns an object whose `content` array holds a text item.

```typescript
server = new McpServer(
  { name: "my-service", version: "0.1.0" },
  { instructions: "Prefer search_items before get_item — IDs aren't guessable." },
);

async init() {
  this.server.registerTool(
    "search_items",
    {
      description: "Search items by keyword. Returns up to `limit` matches.",
      inputSchema: {
        query: z.string().describe("Search keywords"),
        limit: z.number().int().min(1).max(50).default(10),
      },
      annotations: { readOnlyHint: true },
    },
    async ({ query, limit }) => {
      const results = await upstreamApi.search(query, limit);
      return { content: [{ type: "text", text: JSON.stringify(results, null, 2) }] };
    },
  );
}
```